**Q: For a custom payout tool, the agent already knows the recipient and amount from the conversation. Why make my backend look them up again?**

Because values from the agent aren't a safe basis for a risky step. In a Claude Managed Agents (beta) session with async tools, where the agent calls tools from scripts, a custom tool that takes such a step should draw on your own data in two places.

First, fill your approval records from the approver, and never from something that the agent sends. Second, take the step's values from your own records. A refund tool shows the pattern: it accepts only the refund's ID, then looks up the payee itself. Applied to your payout tool, the agent names which payout it means, and your records supply who gets paid and how much.